With a wrist in a cast, a graduate student finds typing at her laptop slow and wants to talk through her thesis outline with Claude instead. Voice mode, Claude's spoken conversation feature, works on the web and in Claude Desktop, and the steps are the same in both.

She logs in to her Claude account and starts a new chat. In the lower right corner of the chat window, she selects the sound wave symbol, which activates voice mode. As she talks, her prompt automatically populates the chat input, and once she finishes telling Claude her prompt, it responds to continue the conversation.

Voice mode doesn't end after one exchange. Claude remains in it until she clicks the "Stop" button, which is also in the lower right corner of the chat window.